The first `advisor()` call matters most, according to Anthropic's Haiku coding prompt for the Claude API's beta advisor tool. The prompt tells a Claude Haiku 4.5 executor that the stronger advisor model "adds most of its value on the first call, before the approach crystallizes." It places that call after any orientation the task needs, such as finding files or fetching a source. The call must still come before substantive work: writing, committing to an interpretation, or building on an assumption. Use this prompt for predominantly coding or write-task workloads.